Kwame keeps a separate configuration folder for client work and points Claude Code at it with an environment variable. After an update, his personal instructions from his home folder are no longer in effect in those sessions.

This comes from a breaking change in Claude Code 2.1.347. When `CLAUDE_CONFIG_DIR` is set, instructions in `~/.claude` stop loading. Keeping them takes two steps in the directory that `CLAUDE_CONFIG_DIR` names. First, add this line to that directory's `CLAUDE.md`:

```
@~/.claude/CLAUDE.md
```

Second, link that directory's `rules` to `~/.claude/rules`. The first step keeps his main instruction file and the second keeps his rules, so Kwame does both in his client configuration folder.